The change-request skill in Anthropic's Operations plugin takes on extra tasks when connectors are available. If an ITSM tool is connected, it creates the change request ticket automatically and pulls the change advisory board schedule and approval workflows. If a project tracker is connected, it links related implementation tasks and dependencies and tracks change progress against milestones. If a chat tool is connected, it drafts stakeholder notifications for the communication plan and posts change updates to the relevant team channels.